Hookify rule files, which match the pattern `.claude/hookify.*.local.md`, can be edited manually as well as toggled through the hookify plugin's interactive configure command. To remove a rule permanently, delete its `.local.md` file. To see all configured rules, run the plugin's list command:

```
/hookify:list
```

The hookify plugin is published in Anthropic's anthropics/claude-plugins-official repository on GitHub.